An architecture practice wants several AI assistants on AWS to work together on project documents, and Farah, who maintains the firm's tooling, is writing typed client code for it. She needs to know what shape to send and what shape comes back.

Claude Managed Agents on Amazon Bedrock, a beta API, calls this multiagent orchestration, and it is configured through a coordinator. On the request side, the type `BetaManagedAgentsBedrockMultiagentParams` has a single form, `BetaManagedAgentsBedrockMultiagentCoordinatorParams`. On the response side, the `agent` carries the resolved configuration as `BetaManagedAgentsBedrockMultiagent`, whose single form is `BetaManagedAgentsBedrockMultiagentCoordinator`.

Farah therefore builds her outgoing configuration with the coordinator type ending in `Params`, and parses what the agent returns with the coordinator type that lacks that suffix.